**Switching cameras with the Zoom Video SDK in a mobile browser**

An app built on the Zoom Video SDK for web may need to switch cameras while running in a mobile browser. The Zoom plugin's troubleshooting guide covers this alongside two other mobile concerns: poor performance, which it addresses by dropping to a lower video quality, and limited screen share, for which it recommends sharing from a desktop instead. For the camera switch itself, the guide's answer is the `MobileVideoFacingMode` enum.